**When the no-music, no-subtitles lines are added by default**

Quoted speech combined with the `--generate-audio` flag is the trigger for suppressing music and captions in a Seedance 2.0 reference-to-video (R2V) request. With both present, the prompt carries the short form below, with no expanded wording and no list of ambient sounds:

```
No music score. No subtitles or on-screen text.
```

This is the default set by the QuickDesign skill, in the reference file `no-music-no-subtitles.md` of the GitHub repository anthropics/claude-plugins-community, and it holds for every prompt that meets both conditions.